**The refusal message isn't anywhere in my code**

Tomás works in data engineering at a logistics company. His Claude Code mod returns settings values from a `settings.read` hook, but they have stopped applying. The debug log shows `settings.read: refused to the engine`, meaning Claude Code's request for settings was refused and every hook's value was dropped. He searched his own code for the reason printed in the line's parentheses and found nothing.

When the reason isn't in your mod's code, the next step is to turn off your other mods one at a time and check the debug log after each until the line disappears. Tomás can turn off the two mods he installed himself. The third was deployed by his organization, so he asks his administrator to turn that one off. If the line stays with no other mod left, he sets the keys in a settings file.